# Comparison sheet: ways to send a JSON outputs schema to Claude

JSON outputs make Claude answer in JSON that follows a schema. Code written during the structured outputs beta and code written today may send that schema differently.

| Method | Beta header | Result |
| --- | --- | --- |
| API field `output_config.format` | None | Current method |
| API field `output_format` | `structured-outputs-2025-11-13` | Accepted, but deprecated |
| API field `output_format` | Missing | 400 error |
| Python SDK v1.0+, `output_format=Model` in `parse()` or `stream()` | None | Works unchanged |
| Python SDK v1.0+, `output_format={...}` | Not the issue | `TypeError` |

The two Python rows share an argument name and differ in what is passed. A Pydantic model succeeds because the SDK sends it as `output_config`. A schema dictionary is refused and has to move to `output_config`. With an existing Python SDK `client`, this call needs no migration:

```python
from pydantic import BaseModel

class Book(BaseModel):
    title: str
    author: str

response = client.messages.parse(
    model="claude-opus-5-6",
    max_tokens=1024,
    messages=[{"role": "user", "content": "Extract the book: Emma, by Jane Austen."}],
    output_format=Book,
)
```

For requests that name the API field directly, move the schema to `output_config.format`; the header only keeps the deprecated field usable.

Structured outputs also combine with three other features. Batch processing handles large volumes at a 50 percent discount, token counting measures a request without compiling the schema, and streaming delivers the output in pieces.